**Pocket card: `ant` commands for a Ruby developer on Managed Agents**

This card assumes an application written with the Anthropic Ruby SDK that uses beta Managed Agents on Claude Platform.

**In the application**

| Need | Ruby path |
| --- | --- |
| agents | `client.beta.agents` |
| sessions | `client.beta.sessions` |

Colleagues who use the Python or TypeScript SDK write these two paths with exactly the same spelling.

**At the terminal**

`ant` is the Anthropic CLI. Whatever API resource you are working with, `ant` exposes it as a subcommand. Two commands come up often.

*Resources as files.* `ant apply` is the recommended way to hold resources in version control.

```bash
ant apply --dry-run
```

- The full set of flags is `--dry-run`, `--yes`, `--force`, `--prune`, `--upgrade` and `--lock-file`.
- The command works out the kind of each file by inference.
- Files refer to one another by path.
- Expect to meet `claude-lock.json` as part of the workflow.
- A CI setup exists for running the command in a pipeline.

*Sessions on screen.* `ant beta:sessions connect` attaches an interactive viewer to a session.

- Keybindings drive the viewer.
- Tool calls can be answered at an allow/deny prompt.
- The `--web` flag gives you a local viewer in place of that one. Its URL and how long it lives are subject to rules of their own, so read those before depending on the link.

**Which one, when**

Reach for `ant apply` when the task is to keep a definition under version control, and for `ant beta:sessions connect` when the task is to look at a session.